Help-desk technician Rosa is diagnosing a colleague's Claude Code plugins and needs to know which file answers which question. A marketplace the colleague uses, hosted on claude.ai, isn't in the list she opened.

The records sit under the plugins root, `~/.claude/plugins` unless `CLAUDE_CODE_PLUGIN_CACHE_DIR` is set:

* `installed_plugins.json` records what Claude Code has installed, with each install's `scope`, `installPath`, and `version`.
* `known_marketplaces.json` records the marketplaces it has fetched.
* `known_marketplaces_claudeai.json` records a marketplace hosted on claude.ai instead, so Rosa should look there.
* `flagged-plugins.json` lists plugins flagged as removed because their marketplace delisted them.
* `mcpb/` holds the files Claude Code extracts from the MCP bundles that plugins declare. This folder requires Claude Code v2.1.324 or later.

If a plugin is flagged as removed, `flagged-plugins.json` lets her check whether delisting was the reason.